**Q: If I tighten my risk calibration in Anthropic's product-legal plugin, my earlier launch reviews get updated to match, right?**

No. The `/product-legal:customize` skill in claude-for-legal covers this case with an example. When you move a pattern from the calibration label "fine" to "needs a real look", the triage command `/is-this-a-problem` and the `/launch-review` command start flagging that pattern. Existing reviews stay as written, and you have to re-run them if you want the new posture applied.

The skill gives two other downstream examples. Adding a launch-review category makes `/launch-review` add a section for it, and `/is-this-a-problem` pattern-matches it in triage. Tightening your marketing claims posture makes `/marketing-claims-review` flag more language as needing substantiation or reframing.